# Closed calls in Claude Managed Agents sessions with async tools

In a Claude Managed Agents session with async tools (beta, header `managed-agents-2026-04-01`), the agent starts scripts, and the scripts call its tools. Some calls wait on you for an answer, such as a confirmation or a custom tool's result. The server can close a call before it finishes, which it does by writing a result with `is_error` set to `true`. Java and PHP name this field `isError`, and C# and Go name it `IsError`.

| Kind of call | Event that closes it |
| --- | --- |
| One of the agent's custom tools | `user.custom_tool_result` |
| MCP tool | `agent.mcp_tool_result` |
| Built-in tool | `agent.tool_result` |

Ending a script closes all of its open calls, including those that wait on you. The server ends a script in cases such as these:

* You interrupt the agent, or the agent ends the script.
* The server can't resume the script.
* The thread's open scripts together pass their memory limit.
* The session is at its budget, and a rule at the cap ends the script.
* An error ends the scripts.
* A stop other than the budget fails the thread of a workflow run.

A call can also close while its script survives. On the primary thread, you can update the agent's tools and remove the tool of a call that waits on you. The server closes that call, and the script receives the error and continues. The session can therefore become `running` although you sent no event. This close can be deferred until the thread next runs, for example after your next `user.message`, and a confirmation sent in the meantime doesn't allow the call.

Once a call is closed, an answer for it has no effect on the call. The thread can still move to `running` and then go idle again.